**Minimal Python example of a traced Claude tool loop?**

Decorate your function with `@beta_tool`, then create the runner and finish it inside your own span. This assumes `client` is a Claude Python SDK client with OpenTelemetry tracing on (beta) and `tracer` is your OpenTelemetry tracer.

```python
import json
from anthropic import beta_tool

@beta_tool
def get_weather(city: str) -> str:
    """Get the current weather for a city."""
    return json.dumps({"city": city, "temp_c": 18, "conditions": "fog"})

with tracer.start_as_current_span("weather_question"):
    runner = client.beta.messages.tool_runner(
        model="claude-sonnet-5-5",
        max_tokens=500,
        tools=[get_weather],
        messages=[{"role": "user", "content": "Weather in San Francisco? One sentence."}],
    )
    final = runner.until_done()
print(final.content[-1].text)
```

The `anthropic.messages.tool_runner` span nests under `weather_question`. Beneath it sit one span per request and one per tool execution.